"Both are on AWS, so our deal should just follow us." That was the reasoning at a photo-book company whose caption writer has run under an Amazon Bedrock private offer. The developer now plans to move the feature to Claude Platform on AWS.

The two are different offerings: Bedrock is partner-operated, while Claude Platform on AWS is operated by Anthropic and billed through AWS Marketplace. A customer with an existing Bedrock private offer should contact their Anthropic or AWS account representative before getting started with Claude Platform on AWS, to ensure that the discounts are applied correctly.

The order matters because discounts can't be applied retroactively to usage from before the private offer is accepted. The developer writes to the representative first and sends caption traffic only after acceptance.